**Recovery steps for `thread_not_found`**

*I manage Claude message threads by hand, without the SDK helper. What exactly do I send after this 404?*

For message threads (beta, header `message-threads-2026-08-12`), rebuild from your own copy of the conversation in three steps:

1. Remove any `cache_control` breakpoints from earlier messages in that copy.
2. Send the whole conversation, including your new messages, with `"thread": {"type": "create"}`. Include `system` and `tools`, which continue requests omit but a create request carries. If a response stopped with `schema_enforcement_failed`, the stop for output that didn't match your schema, exclude it.
3. Take the `id` of the new response and use it as `previous_message_id` in the next `"thread": {"type": "continue", ...}` request.

Since recovery depends on the local copy, keep the full history on your side even though continue requests send only new messages.